**What can act outside the sandbox on a host in Claude Desktop SSH remote sessions**

Deny rules in an SSH host's managed settings restrict Claude's tool calls, yet something in a Claude Desktop remote session can act beyond their reach. It runs under the SSH user's account, outside the sandbox, with no prompt beforehand, on every host the user connects to. It can also approve Claude's tool calls on the user's behalf, just as it can on a device. This is a plugin hook that Claude Desktop copied to the host.